Group spend limits in a Claude Enterprise organization set a default for each person who inherits them. They do not create a shared pot of money. Enforcement compares each inheriting member's own spend with the limit, so the group's combined total is not what gets gated. When the Spend Limits API shows several members inheriting the same group limit, read that value as applying to each of them individually.